**Programmatic tool calling and the cost it targets**

Programmatic tool calling has Claude compose a series of tool calls into a single script. It answers a cost of standard tool use in the Claude API, where each call makes a round trip: Claude calls the tool, the result enters its context, Claude reasons, and only then does the next call go out. Across a chain, those trips accumulate latency and tokens, and most of the intermediate data is never needed again.